**Worked example: mapping a launch onto the Social Media & Scheduling - Automations.app plugin**

Suppose a small team is about to launch a product and wants to know which of its social media tasks match the Social Media & Scheduling - Automations.app plugin. The team compares its needs, one at a time, with the claims in the plugin's Claude marketplace listing.

*Starting material.* The team has a launch to announce. A launch is one of three inputs that the listing names, alongside an article and a website URL, so the team's material fits. The stated output for such an input is two weeks of social media posts.

*Formats.* The team wants short text for image posts, a multi-post explanation, a few short videos, and a set of slides. These correspond to the four things that the plugin is described as writing: captions, threads, scripts for Reels and Shorts, and carousels. For the videos, what the listing names is the script.

*Timing and review.* A colleague wants to read the posts before they go out. The listing says that the plugin builds a social scheduling calendar and exports a review-ready CSV. CSV stands for comma-separated values, a plain-text table format.

*Results.* Finally, the team wants to measure the response to the launch. The plugin is listed as tracking three measures, namely clicks, signups, and sales.